**Do I copy the whole Claude Desktop application-data directory to the new device, or are there things to skip?**

When moving Claude Desktop on third-party (3P) data by copy, skip these:

* `ccd-session-secrets/`, `spaces-present/*/*/link-key`, `ccd-environment-config.json`, and `cowork-enabled-cli-ops.json`. The app recreates them as needed.
* `plugin-mcp-auth/` and `connectors/*/plugin-mcp/`. On Windows and Linux they store sign-ins to plugin servers, which the user repeats on the new device.
* Any `host-creds-*.json` file, a possible leftover from an earlier app version.
* Any `reset-app-data` file. It makes the app erase the user's chats and other data the next time it launches.

If some of them were copied by mistake, quit Claude Desktop on the new device first and then delete them.